When a marketer needs a press release, a case study, a landing page, an email newsletter, a social media post or a blog post, each one calls for the format of its own channel. Claude has a skill that drafts all of these with channel-specific formatting and adds SEO recommendations. It is called /draft-content, and it is part of the Marketing plugin, which can be used in Claude Cowork.